A technology journalist writing about AI usage research was not content with a promise that a system protects privacy; he wanted to know whether anyone had checked. For Clio, Anthropic's system for aggregated, privacy-preserving analysis of how its products are used, Anthropic has conducted extensive testing, auditing and benchmarking. The purpose of that work was to validate that Clio's outputs contain no identifiable private information when Clio is used for research purposes or for aggregate analysis of product usage. The validation is stated for those uses specifically. It should not be read as describing the safety-focused version of Clio, whose results can be linked back to individual accounts under strict access controls. Anthropic's Clio research paper gives detailed information on the privacy evaluations, which the journalist can cite.